**I DMed Claude in Slack and got "I couldn't find a Claude Code environment for your account". It works fine in our team channel, so what gives?**

That reply means Claude couldn't resolve an environment for your DM. In Claude Tag, which is Claude working in your Slack workspace, a one-to-one DM runs on your own account and not on the organization's. The DM is therefore set up differently from the team channel, where an admin sets what Claude can reach and the work bills to the organization. Your first step is simply to mention Claude again. If the message keeps appearing after that, look up Claude Tag's troubleshooting entry "I get an environment error in a DM".